**Adaptive thinking can skip thinking on Claude Sonnet 5.5**

Adaptive thinking (`thinking={"type": "adaptive"}`) on Claude Sonnet 5.5 doesn't guarantee a `thinking` block. Even on a tool-use request with `output_config={"effort": "xhigh"}`, it occasionally skips thinking. Claude API code shouldn't assume the block exists; if one is needed, check the content and retry a few times. This Python SDK loop makes up to three attempts with your `tools` and `messages`:

```python
for _ in range(3):
    response = client.messages.create(
        model="claude-sonnet-5-5",
        max_tokens=16000,
        thinking={"type": "adaptive", "display": "summarized"},
        output_config={"effort": "xhigh"},
        tools=tools,
        messages=messages,
    )
    thinking_blocks = [b for b in response.content if b.type == "thinking"]
    if thinking_blocks:
        break
```